**Troubleshooting: Claude declined a request and no fallback model was tried**

*Symptom.* An application built on the Anthropic SDK receives `stop_reason: "refusal"`, the value that marks a declined request. You expected the SDK's built-in refusal-fallback middleware to send the request again to a fallback model automatically, but your code got the refusal.

*Check 1: Is the middleware registered?* Middleware is code that the SDK runs around each HTTP request. The refusal-fallback middleware ships with the SDK, yet shipping is not the same as being switched on. It does nothing unless you register it.

*Check 2: Which method sent the request?* The middleware handles declined requests that go through the beta messages interface. Compare your call site with the name for your language:

| Language | Interface |
| --- | --- |
| Python | `client.beta.messages` |
| C#, Go | `client.Beta.Messages` |
| Java | `client.beta().messages()` |
| PHP | `$client->beta->messages` |

*Check 3: Was the request streamed?* With streaming, the middleware can hand a refusal back to your code without resending. This can happen even though a fallback model is still left to try, so it does not prove a setup error. Streaming code should still handle `stop_reason: "refusal"` itself.

*Related symptom: the fallback seems missing from your logs.* The second request may have been sent without your logger seeing it. That request travels only through middleware registered after the refusal-fallback middleware. A logging middleware registered ahead of it does not run on the request to the fallback model. Move the logger later in the registration order if you want that request recorded.